**When hooks disagree about a tool call**

One hook says `allow`, another says `ask`, and both are judging the same tool call in Claude Code. The outcome is `ask`, because the stricter answer wins. Add a third hook that returns `defer` and that becomes the result; a single `deny` from any hook overrides all of them. From least to most restrictive, the ranking runs `allow`, `ask`, `defer`, `deny`. This rule governs permission decisions returned by multiple `PreToolUse` hooks, the handlers that run just before a tool executes.